**Is there a built-in runner for testing Agent Skills?**

A developer looking for a built-in way to execute test cases against an Agent Skill will not currently find one. The option available is to build an evaluation system of one's own. Such a system matters because judging whether a Skill's `SKILL.md` instructions really help Claude depends on measurement, and the authoritative measure of that effectiveness is the Skill's set of evaluations.